On a kitesurfing school's beach, a small station writes its readings to a text file. The booking bot's tool opens that file when Claude asks about conditions, and the developer wants the file's contents kept apart from the tool's own introductory words.

A `document` block does this in the Claude API. It goes in the `content` list of the `tool_result` block that answers Claude's call, alongside an ordinary `text` block. For plain text, its `source` object uses `type` `text` and `media_type` `text/plain`, with the file's contents in `data`:

```json
{
  "type": "tool_result",
  "tool_use_id": "toolu_01A09q90qw90lq917835lq9",
  "content": [
    { "type": "text", "text": "The weather is" },
    {
      "type": "document",
      "source": {
        "type": "text",
        "media_type": "text/plain",
        "data": "15 degrees"
      }
    }
  ]
}
```

Computer use and browser use member results cannot contain `document` blocks.